**Q: I'm our Slack admin, so I figured I could run `@Claude connect` in any channel. Claude came back with something about guests in the channel and didn't give me a code. Does the channel really matter?**

It does. To get the Claude Tag pairing code, which links your Slack workspace to a Claude organization, the channel must meet two conditions: it has no guests, and it belongs to a single workspace. If you send `@Claude connect` somewhere else, you can get a message about guests, or about the channel being shared across workspaces, in place of the code. Pick a channel that satisfies both conditions and send `@Claude connect` again there.